**Position of `accumulate()` in the call chain**

*Code review question, Claude API Rust SDK. A teammate says `accumulate()` is something you call on the stream after awaiting it. I can't remember. What does it do, and where does it belong?*

It belongs before `.await`, chained directly onto `create_stream(params)`:

```rust
let mut stream = client.messages().create_stream(params).accumulate().await?;
```

The order is `create_stream(params)`, then `accumulate()`, then `.await?`. Calling `accumulate()` there tells the stream to build the final message in addition to delivering events. You can therefore handle events as they arrive with `stream.try_next().await?` and still get the assembled result afterward:

```rust
let message = stream.final_message().await?;
```

In these snippets, `client` is the SDK client and `params` holds the request parameters.